A model trained on large amounts of code can treat tool orchestration as a programming task. Give Claude Sonnet 5.6, or another supported model, tools in the form of callable Python functions, and it composes them with loops, conditionals and chained calls instead of returning to the model for each step. Bulky results get filtered, aggregated or saved to files by the code, leaving only the final output for the context window. The Claude API calls this programmatic tool calling, and it depends on the code execution tool at `code_execution_20260120` or later.